A new hire named Tomás is due to start on a game studio's tools team, and the team lead wants to check from Terraform whether his address appears among the members of the studio's Anthropic organization. She wonders which settings the lookup demands.

It demands none. The `anthropic_organization_users` data source, a read-only lookup in the Anthropic Terraform provider (public beta), has three arguments, and all three are optional:

- `email` (String) filters by user email.
- `max_items` (Number) is the maximum number of items to fetch.
- `roles` (List of String) filters by organization role.

Since her question is about one address, she sets only `email`:

```hcl
data "anthropic_organization_users" "tomas" {
  email = "tomas@example.com"
}
```

The results come back in the read-only `items` list. She can leave out `max_items` and `roles` entirely.